Two freelance bookkeepers share a receipt-upload service, and the second was never asked to approve an upload the first had allowed. The TypeScript service, built on `claude-sonnet-5` and the SDK's browser toolset (beta), creates its approval function once at startup and reuses it.

Anthropic's example builds the `confirm` callable with a factory, `makeConfirm()` (Python: `make_confirm()`). Each call returns a callable with its own empty `granted` set. A trimmed version that gates every member:

```typescript
const makeConfirm = () => {
  const granted = new Set<string>();
  return async (ctx: BetaConfirmContext): Promise<boolean> => {
    const key = `${ctx.member} ${ctx.tabURL} ${JSON.stringify(ctx.input)}`;
    if (!granted.has(key) && (await askAbout(ctx))) {
      granted.add(key);
    }
    return granted.has(key);
  };
};
```

`askAbout` stands for the developer's prompt; the full example also escapes the URL and input and remembers only `http` and `https` pages. Call the factory once per toolset, and give each user a separate toolset.